The text editor tool, through which Claude views and modifies text files on Claude Platform, supports fourteen models beyond several Claude 4-series ones. The Opus entries are claude-opus-5, claude-opus-5-5 and claude-opus-5-6. The Sonnet entries are claude-sonnet-5, claude-sonnet-5-5 and claude-sonnet-5-6, and Haiku contributes claude-haiku-5-5. From Fable come claude-fable-5, claude-fable-5-1 and claude-fable-5-2. From Mythos come claude-mythos-5, claude-mythos-5-1, claude-mythos-5-2 and claude-mythos-preview.